**`fail` and `unknown` both finished. Do both need edits to the files?** *Experienced with CI, new to the Claude Plugins API. Two versions have `completed` content scans, one with each result. I'd like the first move for each.*

The first moves differ. For `completed` with `fail`, read `reason` in the `content_scan` object to learn the main concern, change the files, and store a new version. If you would rather accept the concern, the alternative is to allow the failed scan in claude.ai.

For `completed` with `unknown`, the first step is simply to store a new version. If that version also reads `unknown` and you have nothing to change in the files, contact support.

Note that members can lose an unpinned plugin after an upload, so check whether yours is pinned before you upload.